**Q: I run an MCP server for a shop. Does everyone have to log in the moment they add my connector to Claude? Most people only want to browse products.**

No. A connector with OAuth sign-in normally asks each person to sign in as soon as they add it, but lazy authentication, also called mixed auth, defers that step. With it, Claude connects to your MCP server, lists your tools, and calls the public ones with no sign-in. The prompt appears only when Claude calls a protected tool, meaning one that acts on the person's account. For a shop, `list_products` could be public while `get_my_orders` is protected. Connecting and listing tools never reach your server's authentication gate, the check in your HTTP handler that refuses protected calls. Keep the public group to tools that are safe without an identity.